**Q: Go compiler says my call to the Claude tool runner's `RunToCompletion` has the wrong arguments and the wrong number of return values. What's the correct shape?**

Pass it a `context.Context` and accept two values back, the final message and an error. The tool runner is the Go SDK's beta helper that executes Claude's tool calls, and `runner` below comes from `client.Beta.Messages.NewToolRunner`:

```go
ctx := context.Background()

finalMessage, err := runner.RunToCompletion(ctx)
if err != nil {
	log.Fatal(err)
}
for _, block := range finalMessage.Content {
	if textBlock, ok := block.AsAny().(anthropic.BetaTextBlock); ok {
		fmt.Println(textBlock.Text)
	}
}
```

Check `err` before you touch the message. `finalMessage.Content` holds content blocks, so each one goes through `AsAny()` and a type assertion to `anthropic.BetaTextBlock`. Only blocks that pass the assertion are printed.